**Asking for one value: a GitHub username**

Kenji's code-review server needs to know the user's GitHub username. So far he has told teammates to type it into their first message, and most of them forget.

With the Model Context Protocol (MCP), specification 2026-07-28, the server can ask directly. It sends an `elicitation/create` request in form mode, which gathers non-sensitive information from the user through a form in the client. For a single field, the params look like this:

```json
{
  "mode": "form",
  "message": "Please provide your GitHub username",
  "requestedSchema": {
    "type": "object",
    "properties": {
      "name": {
        "type": "string"
      }
    },
    "required": ["name"]
  }
}
```

The `message` is the text presented to the user. The `requestedSchema` remains an object even though only one value is wanted: it declares a string property called `name`, and listing `name` in `required` makes that field mandatory.